Claude Fable 5.2 uses `high` as its default effort on the Messages API. Anthropic tested it on 463 of the 478 problems in its SWE-bench Pro subset, those whose reference solutions also pass with no network access. At `high` it solved 96.3% for $1.39 USD per solved task, and at `low` it solved 94.6% for $0.39 USD. Claude Fable 5.1 at its default managed 92.4% for $1.17 USD on these problems, so the `low` setting solved more for about a third of the cost.